**A one-hour Cobrowse token**

One hour, written as 3600 seconds, is the lifetime of the sample tokens in the Zoom plugin's Cobrowse SDK authorization reference. Both the customer sample and the agent sample compute the current time in seconds with `Math.floor(Date.now() / 1000)`. That value becomes the issued-at claim, `iat`. Adding 3600 to it gives the expiration claim, `exp`, as these two lines of the JWT payload show.

```javascript
iat: Math.floor(Date.now() / 1000),
exp: Math.floor(Date.now() / 1000) + 3600
```